**The elapsed-time lever and what it costs in score**

An elapsed-time clock is a tradeoff lever on Claude Platform for making agent runs finish sooner. It has two parts: tell the model that time matters, and show it how much time has elapsed. In Anthropic's tests, runs took 7% to 47% less time and gave up a few points of score. Because quality is exchanged for speed, it is not one of the free wins. The figures are internal and directional, not guarantees.